**The tool-use event as the trigger in async sessions**

The tool-use event (`agent.tool_use`, `agent.mcp_tool_use` or `agent.custom_tool_use`) is the signal to act on when a Claude Managed Agents (beta) session has async tools. As soon as it arrives for a call awaiting confirmation, answer using that event's ID. Waiting for `session.status_idle` is unreliable here, since it might never come. The agent's other work can continue while the call waits, and a call you allow can start even though an earlier call is still waiting.